**Data handling on `/v1/messages` when Claude picks its thinking depth**

Requests to `/v1/messages` in which Claude decides whether and how long to reason fall under two data handling statuses. For HIPAA, the status is eligible. For zero data retention, it is eligible too, though Covered Models face restrictions. That endpoint is the one named as applicable for both, and the Claude Platform feature in question is adaptive thinking.